In multiagent Claude Managed Agents sessions, `allowed_domains` and `blocked_domains` from every agent on the path to a thread are in force together. A roster agent (one the coordinator can call) is held to its own lists, to the lists of each agent that called it, and to the coordinator's current lists. Allow-lists combine by intersection and block-lists by union. The result is that a roster agent can shrink its `web_search` and `web_fetch` access but has no way to enlarge it.